Rafael's on-call handoffs from Claude Cowork are accurate, yet two annoyances remain on his DevOps team. The same flapping disk alert wakes someone again and again with nobody tracking it, and whoever inherits an unresolved issue has to hunt for the instructions to fix it.

Two extra lines in the handoff prompt address these. The first turns the brief into an alert-hygiene backlog, a list of noisy alerts to tune:

```
list any alert that fired more than 3 times so we can tune it
```

The second puts the fix one click away for the next on-call engineer:

```
for anything still open, link the relevant runbook
```

Rafael appends either line or both to his usual prompt in Cowork.